A developer who would rather leave the terminal than keep giving Claude one instruction after another can state the desired end result once. In Claude Code this end result is called a completion condition, and having all tests pass is an example. Claude carries on across turns until the condition is met, which frees the developer to step away. Anthropic's Claude changelog gives this as the purpose of the `/goal` command, shown here with a sample condition:

```
/goal the tests pass
```